A file sitting on your host and the text a tool returns from that file are treated differently. The returned text is a tool result, so it reaches the Managed Agents service. The file itself, and the processes working on it, stay on your worker. This is the boundary drawn by a self-hosted sandbox in Claude Managed Agents (beta), the option for data that can't leave your network. In a cloud environment, sandbox files and state reach Anthropic too.